After a trade fair, an event-equipment rental agent has a stack of business cards. Some of these people may already be in her company's customer database, and others are new. She needs to check who is known, see what was discussed before, and add or correct entries.

Her company uses Salesflare as its CRM, the system that stores customer records, and the Salesflare connector for Claude covers both halves of her job. For checking, it can look up accounts, contacts, opportunities, tasks, notes, meetings and customer interactions in Salesflare. For changes, it can create or update CRM records. With the connector added, she asks Claude to look up each name, then to create a record for a new person or update an existing one. What she can read and write follows the permissions of the connected Salesflare user.